For Claude Models on Google Cloud (Google managed), as for Amazon Bedrock, the data processor is the cloud provider and not Anthropic. Controls equivalent to Anthropic's zero data retention (ZDR) and HIPAA readiness arrangements are therefore described in each platform's own data retention and compliance policies. Similar names can mislead here: Claude Models on Google Cloud (Anthropic managed) and Claude Platform on AWS are different offerings, and on those Anthropic is the processor.